**Q: How can I get alerted when a scheduled run on my self-hosted Claude Managed Agents server never kicks off a session?**

Your release ships with a Prometheus rule for this. Setup takes two steps, in this order:

1. Send your server's metrics to Prometheus.
2. Load the `CMAScheduledRunsMissed` rule from `monitoring/prometheus-alerts.yaml`, which is in your release's archive.

With the rule loaded, you get an alert when a scheduled run starts no session. Once it fires, look for `deployment_id` in the server's log to find which scheduled deployment is affected.

Keep in mind what the alert covers: runs that start no session. A run whose session starts counts as a success even if a model call fails afterward, so checking that the work was finished means reading the session history.